Aisha, an integrations developer at a freight broker, wants her dispatch agent to reach a second external system. She sends an update listing only the new MCP server, with the agent's tools unchanged, and the request is rejected.

Two rules of the beta Update Agent endpoint in Claude Managed Agents on Amazon Bedrock (`POST /anthropic/v1/agents/{agent_id}`) apply. First, every server in `mcp_servers` must be referenced by an `mcp_toolset` in the agent's resulting `tools`, and unreferenced servers are rejected. In a response, such a toolset identifies its server with `"mcp_server_name": "example-mcp"` and `"type": "mcp_toolset"`. Second, `mcp_servers` is a full replacement, so Aisha's list must include the existing server as well as the new one.

The list allows at most 20 servers, and names must be unique. Omitting `mcp_servers` preserves the current servers, while an empty array or `null` clears them.